# How to fix `CONNECT tunnel failed, response 403` in Claude Code's Bash sandbox

Use these steps when a shell command in Claude Code's Bash sandbox fails with `CONNECT tunnel failed, response 403` or `Connection blocked by network allowlist`. A host, below, means the website or server that the command tried to reach.

1. **Read the error.** Press `Ctrl+O` to open the transcript viewer, which shows the failed command's error.
2. **Allow the host.** Add it to the `sandbox.network.allowedDomains` list.
3. **Ask for the reason.** If the request fails again, ask Claude why the sandbox network proxy refused the host.
4. **Apply the fix that matches the reason.**

When the reason is `host is on the deny list`, there are two places to look. Take the host out of the `sandbox.network.deniedDomains` list, or delete the `WebFetch(domain:...)` deny rule for that host.

A reason of `not in this command's allowed_domains` refers to a parameter on the individual command. In the auto permission mode, ask Claude to run the command again with the host included in that command's `allowed_domains` parameter.

If the proxy answers `only managed settings can add it`, the change has to come from an admin, the person who edits managed settings. Send the admin the host name and ask for it to be added to managed settings.